**Questions and answers: data retention and availability for Claude structured outputs**

*What are structured outputs?*
They are a Claude Platform feature in which a request carries a JSON schema and Claude's reply follows it.

*Are they eligible for zero data retention (ZDR)?*
Their ZDR eligibility is "qualified". Your prompts are not stored, and neither are Claude's outputs. One item is kept temporarily, and that item is the JSON schema.

*How long does the schema stay cached?*
It is cached for up to 24 hours, counted from the last time it was used.

*Do these terms hold for every model without limits?*
No. Restrictions apply to Covered Models.

*I set `strict: true` on my tools. Is that treated differently?*
Setting `strict: true` on a tool is called strict tool use. It runs through the same grammar pipeline as structured outputs, so the qualified ZDR terms extend to it. Prompts and outputs go unstored, and the JSON schema alone is cached for as long as 24 hours after its most recent use.

*Is the feature in beta anywhere?*
Its status is stable on the Claude API, on Amazon Bedrock, on Amazon Bedrock (bedrock-runtime) and on Claude Platform on AWS. It is also stable on Microsoft Foundry and on Claude Models on Google Cloud, in both the Anthropic managed and the Google managed form.